`workflow_run.error` is not the last event of a failing dynamic workflow run in Claude Managed Agents (beta). When a run ends with `result.type: "error"`, the server sends `workflow_run.error` first and `workflow_run.status_ended` afterward, and both carry the same error. A client should go on tracking the run past the error event, until `workflow_run.status_ended` arrives.